The tabular-review skill, part of the corporate-legal plugin in Anthropic's claude-for-legal repository, builds a table with one row per document and one column per data point. It tells Claude never to leave a cell of that table blank, on the grounds that a blank cell hides information. When Claude cannot produce a positive answer for a cell, it must record one of three explicit states instead: `not_present`, `unclear` or `needs_review`.